**Teaching Claude how to call the Vercel API**

Connecting Vercel to Claude Tag supplies a credential, and Claude also needs to know how to call Vercel's API. For that knowledge, open the Claude Tag admin settings, go to the **Skills and plugins** tab, and add the matching plugin alongside the connector. The one to choose is the Vercel plugin, which comes from Anthropic's plugin marketplace.